"Only suggest stitches a beginner can manage" is the rule a knitting-pattern app injects mid-chat when a user marks herself as new. Much later, after the app condensed the chat, the rule is no longer in force.

The app added the rule as a mid-conversation `role: "system"` message, and it condenses chats with on-demand compaction, a Messages API beta on select models (header `compact-2026-09-04`). That feature returns a `compaction` block, a signed summary that takes the place of the messages it covers. System messages get no exemption: those inside the summarized range are summarized with the user and assistant turns, and their text instructions stop applying once the block replaces them.

The app should track which injected rules still matter. To bring one back, it sends the instruction again in a `role: "system"` message right after the next new `user` turn and keeps it in the history.